xero-reconcile.md is the Xero reconciliation reference inside the month-end-prep skill of Anthropic's Small Business plugin, which lives in the GitHub repository anthropics/knowledge-work-plugins. It describes itself as a sibling of quickbooks-reconcile.md. A close run against a Xero ledger follows the same sequence and produces the same packet as a close run against QuickBooks. Two things change, because Xero's data model is different: the reads Claude makes to pull the books, and the signal that marks items as "needs attention."